Mixed-TTL billing in Claude prompt caching applies when one request has both 1-hour and 5-minute breakpoints. It charges cache read tokens for `A`, 1-hour cache write tokens for `(B - A)`, and 5-minute cache write tokens for `(C - B)`. Here `A` is the token count at the last cache hit, `B` the count at the last 1-hour `cache_control` block after `A`, and `C` the count at the last `cache_control` block. A `B` or `C` larger than `A` is necessarily a cache miss.